A developer is building a coding agent that migrates a large e-commerce backend to a new web framework. Claude Fable 5.1 acts as the lead agent, the model that plans the job and hands pieces of it to helper agents called subagents. In the first version, each handoff freezes the lead until the helper reports back, even when unrelated modules are waiting to be converted.

For a coding agent in which Claude Fable 5.1 delegates to subagents, Anthropic's guidance is to avoid forcing the lead to stop and wait for each one. On coding tasks, letting it carry on lowers average time to completion at similar quality, token usage, and cost. The developer changes the harness so that the launch tool returns immediately, results arrive in later `user` messages, and a separate tool lets the lead wait when it chooses to.